When Claude Code isn't able to work out safely how long to keep session data, it pauses its age-based cleanup, known as the retention sweep. You may notice this through `/status`, which keeps showing a warning until the problem is corrected if the cause is an unreadable or unparsable settings file, or settings errors with `cleanupPeriodDays` or `desktopSessionCleanupPeriodDays` set. To learn the reason for a pause, look at the `retention_sweep` event.